**Worked example: designing a file-editing agent on the Messages API**

Suppose a developer is building an agent that edits project files and sometimes calls an external API. The steps below apply recommendations from Anthropic's April 2, 2026 article on agent harness design. The harness is the scaffolding of loop, tools, context management and guardrails around Claude.

**Step 1: Rebuild the request on every turn.** Because the Messages API is stateless, Claude has no view of prior turns. The harness sends the instructions, the tool descriptions, every past action and the new context each time.

**Step 2: Keep the cache current.** The API caches context up to a set breakpoint. An agent is a multi-turn application, so the developer moves the breakpoint to the latest message, using auto-caching to do it.

**Step 3: Hold the tool list steady.** Tools are part of the cached prefix, which is invalidated when one is added or removed. If the agent must discover tools as it goes, the developer uses tool search, since it appends and leaves the cache intact.

**Step 4: Protect file writes.** A file may change between Claude's last read and its edit. The developer gives the edit tool a staleness check so that Claude doesn't overwrite a file in that state.

**Step 5: Gate the external call.** Actions that require a security boundary are natural candidates for dedicated tools, and the article names reversibility as often a good criterion. An external API call is its example of a hard-to-reverse action, so the developer makes it a dedicated tool gated by user confirmation.